**Q: I thought `search_workspaces` was the only workspace tool in the iManage Work Connector for MCP. Have I got that right?**

No, it is one of four. The iManage Work Connector for MCP, which connects iManage content to Claude using the open protocol MCP, has these workspace-related tools in its Claude marketplace listing: `get_recent_workspaces`, `get_workspace_profile`, `get_workspace_templates` and `search_workspaces`. Their names point to recent workspaces, a workspace's profile, workspace templates and workspace search. The four belong to a set of 14 tools, which also includes a tool named simply `search`, listed separately from `search_workspaces`.